# How to render and display a fraud-detection run

The fraud-detection skill in Anthropic's anthropics/healthcare GitHub repository screens Medicare/Medicaid claims and produces investigation referrals. Once the workflow result has been saved and `apply-stages.js` has written the stage snapshots, the skill has Claude turn them into reviewable files inside the run directory, the folder named by `FRAUD_OUT_DIR`.

**1. Re-export the run directory and run the renderers in order.** `FRAUD_OUT_DIR` does not persist across separate Bash calls, so the block starts by setting it again to the absolute path printed when the directory was created (step 3 of the skill):

```bash
export FRAUD_OUT_DIR="<abs path from step 3>"
node "${CLAUDE_PLUGIN_ROOT}/skills/fraud-detection/scripts/render-packet.js" --all
node "${CLAUDE_PLUGIN_ROOT}/skills/fraud-detection/scripts/render-dashboard.js"
node "${CLAUDE_PLUGIN_ROOT}/skills/fraud-detection/scripts/render-xlsx.js"
```

The order matters. A provider row on the dashboard gets a link to its packet only when that packet file is already on disk, so packets are rendered first.

**2. Check the output.** The directory should now hold one `provider-packet-<npi>.html` per provider, the dashboard `index.html`, and the spreadsheet `referrals.xlsx`.

**3. Show the dashboard for visual validation.** In Claude Code Desktop with the preview tool available, serve the directory with `npx serve "$FRAUD_OUT_DIR"` and open it in the side-pane preview; the root URL is the dashboard and packet links resolve as siblings. Without a preview tool, try `open`, `xdg-open`, `wslview`, `powershell.exe start` and `cmd.exe /c start` on `index.html`, stopping at the first that works. Headless or non-interactive runs (eval, CI, Cowork) skip this step and only report the path, and a failure to open or serve must not fail the run.

**4. Finish with the locator line**, alone on the last line of the response, so downstream graders and tools can find the artifacts:

```
Run directory: <absolute $FRAUD_OUT_DIR>
```